An advertiser who wants a controlled test of bidding, messaging, landing pages or targeting in Microsoft Advertising, planned without any campaign being launched, can use a skill from Automations.app's Microsoft Ads Optimizer plugin for Claude. The skill that designs such experiments is microsoft-ads-experiments.